**Set the default policy to ask, and most tools now wait for me, but one still runs on its own. Why only that one?**

That tool probably has its own `configs` entry naming another policy. In Claude Managed Agents on Amazon Bedrock (beta), a `configs` entry holds settings for a single tool, and its permission policy overrides the toolset's.

Requiring a person's approval for the toolset's calls takes this value in two places:

```json
{"type": "always_ask"}
```

1. The toolset's `default_config.permission_policy` (Java, PHP: `defaultConfig.permissionPolicy`; C#, Go: `DefaultConfig.PermissionPolicy`).
2. Every `configs` entry (C#, Go: `Configs`) that names a different policy.

Read the agent, find the entries showing another policy, and update them. The update replaces the agent's `tools`, so include everything there that you want to keep. Existing sessions don't receive the update.